**Deletion counts on `ccr_agent_proxy_profile_deleted`**

`ccr_agent_proxy_profile_deleted` is an activity in the Claude Compliance API feed (`GET /v1/compliance/activities`). It records the deletion of a Claude Code agent proxy profile, a named, reusable bundle of access policy. Three fields report what was removed along with the profile: `deleted_credential_count`, `deleted_destination_count` and `deleted_rule_count`. All three are best-effort. Each has a matching flag: `deleted_credentials_unknown`, `deleted_destinations_unknown` and `deleted_rules_unknown`. When a flag is true, the number could not be determined, and a 0 in the paired count does not show that the profile had none of that item.